When a member leaves a Claude Enterprise organization, the route for offboarding their connector access doesn't depend on how that access was set up. The member may have connected an account personally, or the organization may have provisioned the connector centrally with Enterprise-managed authorization (EMA). In both cases the offboarding goes through one place, the organization's identity provider (IdP).